**I never touch the messages, yet thinking from Claude Fable 5.1 gets invalidated after a plugin connects mid-session. How?**

Messages are only one part of what is checked. Under preserved thinking, which Claude Fable 5.1 has, each `thinking` block's `signature` also records the top-level `system` prompt and the set of `tools`. When a plugin connects and your tool list grows, the set of tools you send no longer matches what the earlier blocks recorded, so the Claude API treats it as an edit. A re-rendered `system` prompt that comes out different between requests breaks the match for the same reason. The result is lost reasoning (`drop_block`) or a failed request (`error`).